**Worked example: connecting Claude Tag to a Cloud Storage bucket**

Priya, an organization Owner, wants Claude Tag to read the bucket `example-reports` through a Google Cloud identity, a connection in which Claude exchanges a short-lived token at a workload identity pool.

**Placing the pool.** Her projects sit inside a VPC Service Controls perimeter that restricts `sts.googleapis.com`, and the ingress rule for the token exchange has to allow any identity. The project she first considered already holds other workload identity pools. To keep those pools out of the rule, she creates Claude's pool in a project of its own.

**Connecting.** Under **Cloud roles** on the **Federated agent access** page, she clicks **Connect a Google Cloud identity**. The dialog rejects her **Workload identity provider** value as not matching the form the field describes. Her resource name carries the project ID, so she substitutes the project number. The other usual cause of a rejection, a default service account in **Service account to act as**, doesn't arise, because she created her own.

**Testing.** With `storage.googleapis.com` under **Allowed hosts** and `storage.buckets.get` granted on the bucket, she sends `@Claude` a direct message asking it to run:

```text
curl -sS -o /tmp/resp.txt -w '%{http_code}' https://storage.googleapis.com/storage/v1/b/example-reports
```

Claude reports HTTP 403 with a reason beginning `request blocked: federated connections work only in agent sessions`. A direct message is a personal session, which runs under her own account, so the federated connection can't be used there. She opens a new thread in a Slack channel where the connection applies and repeats the request. This time the status is 200 and the JSON body's `kind` is `storage#bucket`, which confirms both the token exchange and the API call.